Sofia registers her billing bot's URL to receive payment alerts, the registration fails, and she starts guessing between firewall, certificate and application code. In the MCP Events extension (SEP-3415, created 2026-10-05, status Final), webhook mode has the server POST signed events to an `https` callback URL registered with `events/subscribe`. The error for her situation is `CallbackEndpointError` (`-32027`), used in webhook mode only. It means a client-supplied callback endpoint failed verification or could not be reached.

The guessing ends at `data.reason`, which holds one of six `lastError` categories: `connection_refused`, `timeout`, `tls_error`, `http_4xx`, `http_5xx` or `challenge_failed`. Sofia logs that field, reads `tls_error`, and inspects her endpoint's TLS setup.

A URL that is malformed or not `https` gets `InvalidParams` (`-32602`) instead. The number `-32027` was provisional until the SEP's acceptance; the current MCP specification is authoritative.